**I already know exactly which spreadsheet I want Claude to use. Do I have to let it search my Drive, or can I just hand it over?**

You can hand it over. Letting Claude search on its own is one way to use the Google Drive connector; the other is to pick specific Drive files yourself.

A picked file goes to one of two places. It can be attached to the current conversation, or it can be added to a project's knowledge, so that every chat in that project can use it. The project option works only in private projects. The file picker lists your Google Docs, Sheets, and Slides, so a spreadsheet made in Google Sheets is among the files you can choose.